**Q: Federal Register API: how do I narrow results to one agency, recent dates, proposed rules only?**

Use the `conditions` filters on `https://www.federalregister.gov/api/v1/documents.json`. The reg-feed-watcher source catalog in Anthropic's claude-for-legal repository (URLs verified as of May 2026) lists three of them:

```
conditions[agencies][]=<slug>
conditions[publication_date][gte]=<YYYY-MM-DD>
conditions[type][]=PRORULE
```

The first selects an agency by its slug, and the second filters by publication date, written as year, month and day. The third picks the document type and takes RULE, PRORULE, NOTICE or PRESDOCU, matching the rules, proposed rules, notices and presidential documents that the API covers. For proposed rules, PRORULE is the value you want. Full documentation is at federalregister.gov/developers/documentation/api/v1.